**Managing Zoom channel membership by group**

When a Zoom Team Chat integration lists, invites or removes channel members as groups, it finds no plain scope to request. The granular scopes reference in the Zoom plugin (anthropics/knowledge-work-plugins) gives only admin-suffixed OAuth scopes for these endpoints:

```
List channel members (Groups)    team_chat:read:list_groups:admin
Invite channel members (Groups)  team_chat:write:groups:admin
Remove a member (group)          team_chat:delete:group:admin
```

The removal scope is the one with the singular `group`.